Getting Claude Tag spend for each Slack user takes two things in the request: a grouping value and a beta header. The grouping value is `claude_tag_user_id`, placed in `group_by[]`. The header is `anthropic-beta: analytics-usage-cost-2026-08-24`, and it goes on every request since the endpoint is still in beta. Both are sent to the Usage and Cost Analytics API, which serves Claude Enterprise organizations, at `GET /v1/organizations/analytics/cost`.